The `merchant` MCP server gives the anthropics/commerce-agents merchant agent on Managed Agents 18 merchant tools. They are `get_business_snapshot`, `query_metrics`, `get_campaign_performance`, `search_listings`, `get_listing`, `get_inventory_alerts`, `get_order_issues`, `get_pricing_context`, `get_pending_changes`, `recall_memories`, `stage_listing_update`, `stage_price_update`, `stage_inventory_action`, `stage_promotion`, `stage_campaign`, `discard_change`, `save_memory` and `apply_change`. The business hosts this server in front of its back-office systems.